**Q: I'm defining a type for what the Claude API sends back after I create a federation issuer. What's the complete list of top-level fields?**

The 200 response of Create Federation Issuer (`POST /v1/organizations/federation_issuers`) has fifteen fields:

- Identity: `id`, `type`, `name`, `issuer_url`
- Token verification: `jwks`, `check_jti`, `max_jwt_lifetime_seconds`
- Signing-key polling: `jwks_polling_disabled_at`, `poll_status`
- History: `created_at`, `created_by_actor_id`, `updated_at`, `updated_by_actor_id`, `archived_at`, `archived_by_actor_id`

Several can be null: `archived_at`, `jwks_polling_disabled_at`, `poll_status` and all three actor ID fields. The actor IDs are tagged IDs (`user_` or `svac_`) of whoever created, last updated or archived the issuer. When `archived_at` is set, all rules referencing the issuer reject token exchange.